# Troubleshooting: `new_value` and `previous_value` are missing on Claude Code plugin activities

**Symptom.** A report built on the Compliance API feed (`GET /v1/compliance/activities`) shows before and after columns for Claude Code plugin changes, and many rows are blank.

**Check the activity's `type` first.** Two similar activity types define these fields, and they behave differently.

*The type is `claude_code_user_marketplaces_updated`.* This activity records an update, on Anthropic servers, to a user's plugin marketplace selections. Its `new_value` and `previous_value` fields are withdrawn and never populated, so blank cells are expected on every such row. Use the other fields instead:

- `keys_written_count`: how many marketplace selections were added or had their source changed.
- `keys_deleted_count`: how many were removed.
- `deleted_all`: true if one request removed all of the user's marketplace selections.

*The type is `claude_code_user_plugins_updated`.* This activity records an update to the user's plugin selections, that is, which plugins are installed and enabled. The two fields are in use here, and they describe the case where a single plugin's state changed: `new_value` holds the targeted plugin's new enabled state, and `previous_value` holds its earlier one. A null `previous_value` has two possible causes:

1. The plugin did not previously exist.
2. Multiple plugins changed.

For rows without the pair, fall back on the counters. `keys_written_count` gives the number of plugin selections added or whose enabled state changed, `keys_deleted_count` gives the number removed, and `deleted_all` is true when all of the user's plugin selections were removed in one request.

**Fix.** Drop the before and after columns for marketplace rows. For plugin rows, treat both fields as optional strings that can be null, and avoid labelling every null `previous_value` as a newly added plugin.